A board member reading a revenue summary stops at a row claiming that one cause explains 145% of the change. He emails the finance lead to ask whether it is a typo.

It is not necessarily an error. The variance-analysis skill in Anthropic's finance plugin complements a waterfall (a bridge from starting to ending value) with a bridge reconciliation table. Each driver gets its amount, its percent of the total variance and a cumulative total, and the final row equals 100%. The skill's example:

| Driver | Amount | % of Variance | Cumulative |
|---|---|---|---|
| Volume growth | +$800K | 145% | +$800K |
| Expansion revenue | +$400K | 73% | +$1,200K |
| Price reductions | -$200K | -36% | +$1,000K |
| Churn / contraction | -$350K | -64% | +$650K |
| FX tailwind | +$50K | 9% | +$700K |
| Timing (deal slippage) | -$150K | -27% | +$550K |
| **Total variance** | **+$550K** | **100%** | |

The skill notes that an individual driver can exceed 100% when there are offsetting items, as the negative rows are here.